**Q: Kubernetes, self-hosted Claude Managed Agents, database just restored. Do I upgrade both Helm charts now?**

Only the server chart. Run `helm upgrade` on it and leave the sandbox chart alone, because upgrading that chart starts sandboxes, and those have to wait until you've paused agents again and protected the workspace volumes.

If `helm upgrade` fails even though the servers are ready, fix the failure before you continue. Ready servers aren't a reason to move on.

Autoscaling changes the picture: with it, the usual `helm upgrade` doesn't start servers that are stopped. In that setup, follow the separate two-step "Autoscaled servers" procedure to start them.